Someone who wants to handle GoHighLevel tasks inside a Claude chat, for example by getting today's plan, checking each person's open and overdue items, writing new tasks in everyday language, rescheduling them or ticking them off, can do so with a plugin from the Claude marketplace. Working with project boards depends on one condition: the user's GoHighLevel location must have Project Management switched on. The plugin is called Task Manager for GoHighLevel and appears under claude.com/marketplace/plugins.